The Zoom Video SDK UI Toolkit, a pre-built video chat interface, has core components that need no paid plan. `preview` handles pre-session device selection and virtual background. `video` lays out sent and received video, and `audio` supplies the audio button and controls. `share` is screen sharing, `chat` is in-session chat and `users` is the participant list. `settings` covers device config, virtual background and stats, `viewMode` offers grid/speaker view options, and `leave` adds the leave/end session button. The partner-built Zoom plugin for Claude lists them as `featuresOptions` toggles.